**`HuggingFaceEmbedding` and `BAAI/bge-base-en-v1.5` alongside Claude**

`HuggingFaceEmbedding`, from `llama_index.embeddings.huggingface`, supplies the embedding model in the Claude Cookbook notebook "RAG pipeline with LlamaIndex" (Python, March 1, 2024). The notebook gives it `model_name="BAAI/bge-base-en-v1.5"` and stores the result as `embed_model`. Claude Opus 5.5 is the LLM in the same retrieval-augmented generation (RAG) pipeline, so the embedding role and the language model role are filled by two different models.

```python
from llama_index.embeddings.huggingface import HuggingFaceEmbedding
embed_model = HuggingFaceEmbedding(model_name="BAAI/bge-base-en-v1.5")
```